An insurance company's counsel is stopped partway through logging a dispute because no conflicts check has been run. A colleague can do the check this week, and she wants to know whether she may keep going meanwhile.

In the litigation-legal plugin of Anthropic's claude-for-legal repository, the `/matter-intake` skill offers two non-bypass paths when the status is `not-run`. Path 1 pauses the intake until she clears conflicts and returns with `status: cleared`, or `status: waived` with a rationale.

Path 2 lets the intake proceed, but only when the Conflicts clearance section of the practice profile (`CLAUDE.md`) declares parallel intake acceptable. It captures who is running conflicts, when they are expected to return and which entities they are checking. The matter row carries `conflicts.status: pending`, `/portfolio-status` flags it on every run, and `/matter-update` re-prompts until it is resolved.